**`toolrunner.NewBetaToolFromJSONSchema`**

`toolrunner.NewBetaToolFromJSONSchema` creates a tool for the beta tool runner in the Anthropic Go SDK. Its three arguments are a name, a description and a handler, the function that executes the tool. It returns the tool and an error. The handler receives a context and a struct tagged with `jsonschema`, and returns an `anthropic.BetaToolResultBlockParamContentUnion` plus an error.

```go
type GetWeatherInput struct {
    City string `json:"city" jsonschema:"required,description=The city name"`
}

weatherTool, err := toolrunner.NewBetaToolFromJSONSchema(
    "get_weather",
    "Get current weather for a city",
    func(ctx context.Context, input GetWeatherInput) (anthropic.BetaToolResultBlockParamContentUnion, error) {
        return anthropic.BetaToolResultBlockParamContentUnion{
            OfText: &anthropic.BetaTextBlockParam{Text: "Sunny in " + input.City},
        }, nil
    },
)
```